The Experience Simulator is a Netomi tool in which teams watch how ADX, Netomi's Agentic Digital Experience system, responds to synthetic customers with different histories, goals and circumstances. As Netomi President Justin Wexler describes it, teams refine their objectives and policies before deployment and then measure the live experience against them. He said a team can direct the outcomes it cares about without having to script every possible customer journey.